The finance team at a regional food bank has three people. At month end they handle gift records, match them against deposits and prepare reports for the board, and the controller, Dev, wants to know whether one tool is meant for a team like theirs and covers all of those steps.

The Chariot plugin for Claude names its audience plainly: it is built for nonprofits and their finance teams. According to its listing in the Claude marketplace, Chariot brings the entire donation workflow into the conversation, and it names four parts of that workflow: records, deposits, reconciliation and reporting. Those four match the stages Dev's team works through. The team would add the plugin to Claude and connect the food bank's Chariot account to use it.